# Reference card: workflow settings by SDK language in Claude Managed Agents

Two settings govern dynamic workflows, the Claude Managed Agents beta feature (header `managed-agents-2026-04-01`) that lets an agent write a workflow, a program that runs many agents, and start runs of it. Their spelling depends on the SDK language.

| Purpose | Default spelling | Java, PHP | C#, Go |
|---|---|---|---|
| Block on the agent that holds the setting | `multiagent` | `multiagent` | `Multiagent` |
| Turns dynamic workflows on or off | `workflows` | `workflows` | `Workflows` |
| List, inside the workflows setting, of predefined agents for runs | `predefined_agents` | `predefinedAgents` | `PredefinedAgents` |

## Two kinds of agent

A predefined agent is one that you name in the list above. An inline agent is one that the workflow program defines itself. A run can use either kind, so an agent that appears in a run isn't necessarily one you listed.

## Where those agents sit

A workflow run is a single execution of a workflow, and it is organized in three layers:

1. **The run.** The server executes the workflow in the background.
2. **Phases.** The workflow can break its work into named stages. "Read the contracts" is an example of a phase name.
3. **Agent threads.** Within a phase, the program runs agents. Every one of them, inline or predefined, gets its own session thread, created by the server as the workflow calls for it.

## Separate threads, common files

A separate thread doesn't bring a separate set of files. All of a run's agents operate in the session's sandbox and work with the same files there. Keep this in mind when you design a predefined agent that writes files, since other agents in the run work with those files too.